**Q: Claude for Desktop shows no MCP controls at all. I assumed they were always there and I'd add my server through them. Is my install broken?**

Their absence is expected until a server is set up. Claude for Desktop displays its Model Context Protocol (MCP) UI elements only when at least one server is properly configured.

To configure one, open `claude_desktop_config.json` (creating it if needed), add an entry under the `mcpServers` key, save the file, and restart Claude for Desktop. An entry for the Spring AI Java weather server on macOS or Linux looks like this:

```json
{
  "mcpServers": {
    "spring-ai-mcp-weather": {
      "command": "java",
      "args": [
        "-Dspring.ai.mcp.server.stdio=true",
        "-jar",
        "/ABSOLUTE/PATH/TO/PARENT/FOLDER/mcp-weather-stdio-server-0.0.1-SNAPSHOT.jar"
      ]
    }
  }
}
```

Replace the placeholder with the absolute path to your JAR.